At a music school, a developer's lesson-plan generator loads an old settings file at startup. She recently ran `ant auth login`, picked the workspace for her new project, and created her SDK client with no arguments, but the calls aren't using her sign-in.

The settings file defines `ANTHROPIC_API_KEY`. When that environment variable is set, the Claude SDK and the `ant` CLI use it and don't look for a CLI sign-in at all. They skip Workload Identity Federation, the short-lived token method for CI, servers, and clusters, in the same way. A leftover key therefore takes priority over both methods. A credential passed to the SDK in code comes before the variable.

To get her sign-in used, she unsets `ANTHROPIC_API_KEY` everywhere the generator runs, including that file, and checks which credential the CLI now uses:

```bash
ant auth status
```